**Support reply: "My Go service ran on Bedrock without a region, so why does it fail now?"**

Thanks for the report. Your service moved from Amazon Bedrock, which AWS operates, to Claude Platform on AWS, which Anthropic operates through AWS infrastructure. The two coexist, but their setup rules differ.

The failure happens while the client is built, before any request is sent:

```go
import anthropicaws "github.com/anthropics/anthropic-sdk-go/v2/aws"

anthropicaws.NewClient(ctx, anthropicaws.ClientConfig{})
```

With an empty `ClientConfig`, both required values have to come from the environment. `AWS_REGION` names the AWS region, and `ANTHROPIC_AWS_WORKSPACE_ID` names the Claude workspace that receives your requests. Neither has a default. The `AnthropicBedrock` client falls back to `us-east-1` when no region is given, but this platform has no such fallback. The region becomes part of the host that the client calls, `https://aws-external-anthropic.{region}.api.aws/v1/...`, and the same `aws-external-anthropic` string is the service name under which requests are SigV4-signed.

Two more Bedrock habits need to go while you are editing. Remove the `anthropic.` prefix from model IDs, because this platform expects the bare first-party form, such as `claude-opus-5-6`. Also drop any logic that disables features because Bedrock lacks them, since Bedrock's feature-availability restrictions do not apply here.

Once both variables are set, you may meet a different error. An absent workspace ID stops the client at construction, whereas an incorrect one gets as far as the server. If a 403 comes back, compare the value of `ANTHROPIC_AWS_WORKSPACE_ID` with the workspace you meant to use.